**How do I limit which teammates can call Claude?**

*We use Claude Models on Google Cloud (Anthropic managed). I figured I'd ask Anthropic to block certain callers. Is that the route?*

Use Google Cloud's IAM roles, since Google Cloud handles access for this offering. Requests arrive at its gateway, `claude.googleapis.com`, which first checks the caller's Google Cloud credentials and then checks that the caller holds the IAM permission the request needs. Only after both checks does the gateway forward the request to Anthropic, whose job is to validate the request.

A teammate without the needed permission receives an HTTP 403 error, and that error comes from Google Cloud. To let the person in, grant the permission through an IAM role.